**Code review: a search tool handler for the Claude Messages API (Python SDK)**

The pull request adds a handler that returns internal knowledge base articles to `claude-opus-5` as `search_result` blocks, the content type that lets Claude cite an application's own text. The submitted code, where `articles` holds records from the team's own store:

```python
tool_use = response.content[0]

results = [
    SearchResultBlockParam(
        type="search_result",
        source="https://example.com/article",  # placeholder, articles have no URL
        title=a.title,
        content=[TextBlockParam(type="text", text=a.body)],
        citations={"enabled": a.is_primary},
    )
    for a in articles
]
```

**Comment 1, first line.** Indexing position 0 assumes that the `tool_use` block leads the response, which is not always true. Iterate instead, and handle a missing block:

```python
tool_use = next((block for block in response.content if block.type == "tool_use"), None)
```

**Comment 2, `source`.** The placeholder URL is unnecessary. This field accepts any stable string, so use each article's internal identifier, in the style of `kb://article-1234`. Citations carry the source you provide, and a shared placeholder would make the articles look like they came from one place.

**Comment 3, `citations`.** Driving `enabled` from `a.is_primary` yields `True` for some results and `False` for others. All search results in a request must use one setting. Replace it with `citations={"enabled": True}`.

**Comment 4, `content`.** Some draft articles have an empty body, and `text` must be a non-empty string, so filter those out. The follow-up ticket proposes adding article screenshots to this array. That won't work: search results hold text only, every item must have `type` set to `"text"`, and images and other media are unsupported there.